A developer of a warehouse scheduling assistant has added and verified a Google Cloud KMS key in the Claude Console. He selects his workspace on the Data retention page, and no **Encryption key** setting is shown. His organization has legacy zero data retention (Legacy ZDR).

Such organizations take a slightly different path when attaching a customer-managed encryption key (CMEK), the key from their own cloud account that protects a Claude Platform workspace's data:

1. Select the workspace from the dropdown menu at the top of the Data retention page.
2. Select **Standard data retention**, which makes **Encryption key** appear.
3. Select the key and click **Save**.
4. Click **Accept** on the data retention terms.

CMEK on Claude Platform needs a workspace that retains data. Attaching the key is permanent, since it can't be removed from the workspace or replaced afterward.